**We're moving a compacting agent to Claude Sonnet 5.5. Our plan is to set `"drop_block"` and forget about stale reasoning. Any catch?**

Check your thinking setting first. On Claude Sonnet 5.5, and on Claude Haiku 5.5 too, the `block_binding` object that holds `prefix_mismatch_behavior` works only with `thinking: {"type": "adaptive"}`:

```python
thinking = {
    "type": "adaptive",
    "block_binding": {"prefix_mismatch_behavior": "drop_block"},
}
```

With any other thinking setting on those two models, you have two routes for turns kept after compaction (beta). One is to remove their `thinking` and `redacted_thinking` blocks. The other is to meet every condition for kept thinking: each compaction runs on a model with preserved thinking, the kept turns directly follow the summarized messages and are sent unchanged, and `system` and `tools` stay the same. The setting itself needs the `thinking-binding-controls-2026-08-01` beta header.